`! ant models list`, typed in Claude Code, runs an Anthropic CLI (`ant`) command outside the Bash sandbox, which is the effect of the `!` prefix. It matters when the sandbox is on and `ant` uses an OAuth profile: a sandboxed call can't save a renewed token, and a new sign-in may follow. Type the command first, once the `expires` time in `ant auth status` has passed.

```
! ant models list
```